**We moved our MCP server to a new hostname and left a redirect on the old one. Claude will just follow it, won't it?**

Don't count on that. A connector URL that redirects to a different host is one cause of the "Authorization with the MCP server failed" error in Claude. Inspect the response headers of the URL you registered:

```bash
curl -sI https://your-server.example.com/your-mcp-path
```

If the status is a `3xx` redirect pointing to a different host, change the connector so that it uses the redirect target as its URL. In your case that means registering the new hostname directly instead of the old one. The check passes when the registered URL no longer answers with a cross-host `3xx`.